# Decision guide: which GitHub activity type answers your question?

The Compliance API endpoint `GET /v1/compliance/activities` has several GitHub-related activity types. Pass the right one in the `activity_types[]` query parameter. GHE stands for GitHub Enterprise.

| You want to know | Activity type |
|---|---|
| When a GitHub integration was enabled for the organization | `claude_github_integration_created` |
| When a GitHub integration was disabled for the organization | `claude_github_integration_deleted` |
| When a GitHub integration's configuration was updated | `claude_github_integration_updated` |
| When a user connected to a GHE instance | `ghe_user_connected` |
| When a user disconnected from a GHE instance | `ghe_user_disconnected` |
| When an admin created, updated or deleted a GHE configuration | `ghe_configuration_created`, `ghe_configuration_updated`, `ghe_configuration_deleted` |

**Read the integration names by their meaning.** For GitHub integrations, "created" marks enabling and "deleted" marks disabling.

**Was this the first setup?** A `claude_github_integration_created` activity can include `enabled`, the state after the change, and `previous_enabled`, the state before it. `previous_enabled` is null when the integration had never been configured, whereas `false` says that it was not enabled before this change. The activity can also hold an `attestations` array of objects. A `claude_github_integration_deleted` activity has optional `enabled` and `previous_enabled` fields as well.

**Admin action or user action?** The `ghe_configuration_*` types describe an admin's work on a configuration, and each has an `actor` and a `ghe_configuration_id` string. The objects `GheUserConnected` and `GheUserDisconnected` describe a user's own connection instead. Their `ghe_configuration_id` is optional and may be null, so not every connection record can be tied to a configuration by ID.